**All our Claude Desktop sessions run on a central server, none on laptops. I assume I should add `autoAllowBashIfSandboxed` to the server's managed settings to avoid the new shell prompts?**

No, leave it out. With `autoAllowBashIfSandboxed` in its managed settings, that server refuses to start sessions.

You also don't need it. Claude Desktop v5.11492.5 (2026-11-13) made most sandboxed shell commands ask first, but it changed nothing about shell prompts in a third-party deployment that runs every session on a server and none on the device. Such a server runs its own Claude Code, not the copy bundled with the app. This applies to a server that is not an SSH host; for SSH hosts, the key does go in the `sandbox` block of the host's `managed-settings.json`.